To cut costs, a team lead at a travel booking company told Claude's automated reviewer to ignore Claude's own fix commits. A week later, Marta finds a billed review that started right after one of those commits, and she wonders whether the setting took effect.

It may be working as designed. The **Skip reviews of Steward's own pushes** switch has Code Review skip pushes from PR Steward, the Claude feature that commits fixes to pull requests, but such a push can still start a billed review.

One example is a review in progress: PR Steward pushes while a review of the pull request is queued or running. Another is an unreviewed commit from someone else: PR Steward pushes on top of a commit that another person pushed and that Code Review hasn't finished reviewing. These are examples, not a full list, so Marta still budgets for some reviews after PR Steward's pushes.